Conflicts on a write to a Claude organization's IP allowlist through the beta Admin API need two different responses. When another change to the organization was under way, a short wait of a few seconds and a resend is the fix (409 `ip_allowlist_busy`). When the version that you sent differs from the stored list's, fetch the list, apply your edit to it and submit the result (409 `ip_allowlist_version_mismatch`). Switching the allowlist on or off doesn't alter that version, since only the ranges determine `ip_ranges_version`.